`values.yaml` and the name `mcp-tunnel` are the defaults in Helm troubleshooting commands for a Claude Enterprise MCP tunnel, unless a step says otherwise. Docker Compose commands assume the install's deployment directory as the place they run. An install with another install name uses that name instead of `mcp-tunnel` in each step and command. Argo CD and `kubectl apply` installs, Kustomize included, follow the Helm instructions wherever their tool has none of its own.